**We've been running self-hosted Claude Managed Agents for a while with credentials in its database. What does connecting a secret manager change?**

It changes where the secrets of new vault credentials are stored. With this optional feature, which only self-hosted Claude Managed Agents has, the server puts those secrets in your own secret manager instead of its database. Note the word "new": the feature covers credentials that you create once it's set up.

Removal needs more care afterward. If deletion in the secret manager fails, the archive or delete request still succeeds, so check the server's log for a failed removal and delete the secret yourself. AWS Secrets Manager and Azure Key Vault also let you recover a deleted secret until its recovery period ends.